A sailing school's Python worker drafts a full navigation course with Claude. Its current check treats only a length cutoff as a reason to continue, so runs that stop on time or during a paused turn are filed as failures.

Resumable Messages (beta, `betas=["resumption-2026-10-08"]`) can pause a turn at three kinds of stop: `max_tokens`, `server_timeout` and `pause_turn`. With the Python SDK, where `paused` is the streamed final message, the check looks like this:

```python
resumption = None
if details := paused.stop_details:
    match details.type:
        case "max_tokens" | "server_timeout" | "pause_turn":
            resumption = details.resumption

if resumption and resumption.type == "available":
    token = resumption.token
```

The first condition confirms that `stop_details` exists, and the `match` selects the three pausing types. A matching stop does not guarantee a token, since a short response might not get one. The worker sends the resuming request only inside the final `if`.